**Q: I've run a lot of reprioritization meetings. How does the roadmap-update skill approach reshuffling priorities, and does it force a scoring method on me?**

A scoring method is optional. In Anthropic's Product Management plugin, the roadmap-update skill tells Claude to begin by asking what changed: new information, a strategy shift, a resource change or customer feedback. Claude is then to apply a prioritization framework if helpful. The skill names four: RICE, calculated as (Reach x Impact x Confidence) / Effort; MoSCoW, which sorts items into Must have, Should have, Could have and Won't have; ICE, a simpler score that rates items 1-10 on three dimensions; and value-vs-effort. Finally, the skill has Claude show a before/after comparison of the items' order or priority.